The engineer behind a chat bot for a board-game community has decided to redirect all of her application's `httpx` usage to the new HTTP library in one place, as part of moving to the `anthropic` Python SDK 1.x. Her question is where the lines belong.

SDK 1.x uses `httpx2`, the API-compatible fork of `httpx`. To alias it process-wide, the very first lines of the application's entry point are `import httpx2` followed by `httpx2.alias_httpx()`:

```python
# the very first lines of the application's entry point
import httpx2

httpx2.alias_httpx()

import httpx  # now the httpx2 module: httpx.Client is httpx2.Client
```

From that point on, any `import httpx` in the bot yields the `httpx2` module. The position matters because the function raises `RuntimeError` if `httpx` or `httpcore` has already been imported. The pattern applies to applications only.